**A 403 when setting up a new memory store**

Suppose a setup script lists memory stores successfully on Claude Models on Google Cloud (Anthropic managed), then receives HTTP 403 from `POST /v1/memory_stores`. That pattern fits a caller holding only `roles/claude.viewer`, which has two of the six memory store permissions, `memoryStores.get` and `memoryStores.list`. Making a store needs `memoryStores.create`. That permission, along with `memoryStores.update`, `memoryStores.archive` and `memoryStores.delete`, comes with `roles/claude.user` or `roles/claude.admin`. Granting either role on the Google Cloud project supplies the missing permission.